**Editing the selected roles later, and undoing it all**

*The pop-up where I chose roles for Inference hooks is gone. How do I add another one? Also, does flipping the main switch off keep my settings?*

That dialog box opens when you set **Inspect** to **Only selected roles** in Inference hooks (Claude Enterprise). After the switch, add or remove roles in the role selector under **Inspect**.

Turning **Limit by role** off doesn't merely pause the scoping. Once you confirm, it removes every excluded role and turns **Only selected roles** off, and you're back to inspecting everyone with your AI security server. If you might want an exclusion list again, write the roles down before confirming.